**Why more coverage alone is not enough in a fixed-length assessment**

Real attacks usually chain small weaknesses across code, configuration, identity and deployment settings, and following those connections by hand across a large portfolio is slow even for a skilled operator. For that reason, Anthropic wrote in October 2026, reading more software would not by itself close the gap in a time-limited security assessment. One company, which builds technology for defense, civil, national security and commercial missions, both widened its review and looked for such exploit chains: Booz Allen, working with Claude Mythos Preview.